**Custom or missing `systemPrompt` on Claude Opus 5**

`systemPrompt` controls which system prompt a Claude Agent SDK query uses. If you supply a custom prompt, or leave `systemPrompt` out, Claude Code doesn't build its system prompt. On Claude Opus 5, this means the line telling Claude not to call the Agent tool (the tool that invokes subagents) unless asked is absent. The remedy is to take the delegation instruction from the Opus 5 prompting guide, which can be added to any prompt, and put it in your own prompt.